Nikhil never needs the vendored libraries in his team's repository, but a colleague patches them regularly. He wants Claude kept out of that code in his own sessions only, and he launches from a different folder almost every time.

Claude Code's `Read` deny rules, listed in `permissions.deny`, block Claude from opening matching files. To apply them only to yourself, put them in `.claude/settings.local.json` at the repository root. That file loads in every CLI session inside the repository, whichever directory the session starts from. The exception is the cases where Claude Code doesn't use the repository root, such as on Windows.

Relative patterns anchor at the session's working directory, so Nikhil, who starts in subdirectories, uses a `//`-absolute path:

```json
{
  "permissions": {
    "deny": [
      "Read(//absolute/path/to/repo/**/vendor/**/*)"
    ]
  }
}
```